`agent-memory-2026-07-22` and `managed-agents-2026-04-01` are both beta headers involved in Claude Managed Agents memory, and each covers different calls. The first goes on memory store requests, the calls that operate on the public beta stores of cross-session text documents. The second applies when a store is attached to a session, since attaching is a session call. The two must not be combined on a memory store request, which returns a 400 if both are sent.